**Testing the secret manager from the server's own environment**

A secret manager check for self-hosted Claude Managed Agents belongs in the place where the server runs, using the same environment. Kubernetes deployments do this with a Job under the server's service account. Docker Compose deployments execute the binary inside the `cma-server` container; this is the Arm form, where `linux_arm64` takes the place of `linux_amd64`:

```bash
docker compose exec cma-server /opt/cma-server/bin/linux_arm64/cma-server validate-store -config /etc/cma-server/config.yaml
```

A server on a host uses `./cma-server validate-store -config /etc/cma-server/config.yaml`. In every case the subcommand is `validate-store`.